Recording what Claude streamed back, inside the Anthropic SDK's OpenTelemetry span, takes content mode (`content` instead of the default `metadata_only`) plus the right reading method. A Java developer uses `messages().createStreaming()`, a C# developer `Messages.CreateStreaming()`, and a Go developer `Messages.NewStreaming()`. PHP has `messages->createStream()`, and Rust chains `create_stream(params).accumulate()`. No other way of reading puts the response on the span. All five are language-specific forms of `messages.stream()`.